`fastMode`, passed in a session's `settings`, took effect on Claude Models on Google Cloud (Anthropic managed) in version 0.3.352 of the Claude Agent SDK for TypeScript. That release added fast mode on this platform: sessions that pass the setting run fast and are charged the fast mode price. Fable has an extra condition, since a session runs fast on Fable only if it starts or resumes on it.